Something odd happened to a value in the configuration of a postal-tracking agent: the developer typed `0123` for a text setting, the Kubernetes deployment reported no error, and the server ended up with something else.

The settings file of a self-hosted Claude Managed Agents server is YAML, and text that looks like a number or a boolean has to be quoted there. The value should be written as `"0123"`. The same goes for a text value that reads like `true`, which is written `"true"`.

Leaving the quotes off can fail in two ways. The server might not start, or Helm might change the value with no error. The rule applies to the file in either deployment: `compose.config.yaml` for Docker Compose, and the `server.config` value of the server Helm chart for Kubernetes.